**Do smaller Claude models get batch pricing too?**

*I thought batching was something Anthropic reserved for the big Opus models. My classification job runs on `claude-haiku-5-5`. Must I move up a tier to send it asynchronously?*

Stay on the model you have. Batch processing, which Claude Platform offers through the Message Batches API, is available on every Claude model, not just Opus. A batch groups many Messages requests and processes them asynchronously at 50 percent of standard API prices. Supported IDs include `claude-haiku-5-5`, `claude-haiku-4-5-20251001`, `claude-sonnet-5-6`, `claude-opus-5-6` and `claude-fable-5-2`. One batch feature does vary by model: with the extended output beta, a request for more than 128,000 output tokens fails on Claude Opus 5.6 and Claude Sonnet 5.6, even with the beta header.